The built-in browser is a browser panel inside the Claude desktop app that sits next to the task. In it, Claude can open sites, read pages, click, type, and fill forms, and the user watches each step as it happens. The panel keeps its own tabs and history, separate from the user's own browser, so Chrome stays free for the user while Claude works in its own window.